**Recovering from expired Google Cloud credentials in Claude Code**

Expired or unloadable GCP credentials can be renewed automatically when Claude Code works through Google Cloud's Agent Platform, formerly Vertex AI: it can run a command of your choice to get new ones before retrying the request. Placement matters, because a command defined in project settings like `.claude/settings.json` follows the workspace trust rule that governs hooks in settings files, and that rule includes `-p` sessions in never-trusted folders. The setting that holds the command is `gcpAuthRefresh`, shown here for a file such as `~/.claude/settings.json`:

```json
{
  "gcpAuthRefresh": "gcloud auth application-default login",
  "env": {
    "ANTHROPIC_VERTEX_PROJECT_ID": "your-project-id"
  }
}
```